Tomás built a Python service that sends product photos to Claude on Amazon Bedrock, and the purchasing team now wants it to handle supplier catalogs saved as PDF files. His first idea is to put the catalog's bytes into the same `"image"` object that the photo code already uses.

The process for PDFs is similar to image handling, but the message content differs: a PDF goes in a `"document"` object instead of an `"image"` object. That object carries `"format"` set to `"pdf"`, a `"name"` holding the filename without its extension, and a `"source"` holding the file bytes. For a file called `catalog.pdf`, the user message content looks like this:

```python
with open("./catalog.pdf", "rb") as f:
    file_bytes = f.read()

content = [
    {"document": {"format": "pdf", "name": "catalog", "source": {"bytes": file_bytes}}},
    {"text": "List the product categories in this catalog"},
]
```